**Choosing how much developers can adjust in Claude Code**

An admin rolling out Claude Code has to decide whether developers may build on the organization's settings or must live within them. When developers should be able to extend a shared starting point, the fitting choice is what Anthropic's enterprise guide to securing coding agents (November 23, 2026) calls the baseline configuration. When no developer should be able to alter the rules, the guide's term is locked. Both sit on top of the defaults. Admins use claude.ai admin settings for sessions in the cloud and managed settings for sessions that run locally.